# Refactoring notes: replacing old continuation logic with Resumable Messages

An existing Claude API client usually has its own branch for each stop reason, written from the documentation of whichever feature introduced it. Once a request enables Resumable Messages (beta, header `resumption-2026-10-08`), those per-feature steps no longer govern. For the same stop, the Resumable Messages rules supersede them. Three habits in older code need attention.

## Habit one: editing the request between calls

A resuming request sends the resumption token to continue the turn, and it has little freedom. Outside a short list of changeable fields, such as `max_tokens` and `stream`, every field must match the earlier request. The beta headers, the user profile and the complete blocks must match too. A helper that toggles a beta header per call or tidies finished blocks breaks this rule. The permitted departures are the latest `container` ID and the changes documented for Resumable Messages with other features and for refusals and fallback.

## Habit two: expecting a pause anywhere

Four kinds of request can pause only straight after a server tool call or result:

- those that set an output format
- those that include a strict tool
- some of those that use `stop_sequences`
- those sent to a model that can't continue an incomplete block

## Habit three: deleting the no-token branch

Keep a path for stops that arrive without a token. A compaction request will never have one. Neither will a response whose follow-up would overflow the context window or exceed the request size limit. Short responses may lack one, and since other conditions can also prevent a token, test the response itself instead of predicting from the request.